**I've got `claude -p` running in a script. Which other flags are worth knowing?**

Three options come up often alongside `-p`, the flag that runs Claude Code non-interactively:

* `--continue` carries on a conversation, which helps when one scripted call follows up on an earlier one.
* `--allowedTools` auto-approves the tools you list.
* `--output-format` gives you structured output.

As an example of the second one, this command lets Claude read files, edit them, and run Bash with those tools already approved:

```bash
claude -p "Find and fix the bug in auth.py" --allowedTools "Read,Edit,Bash"
```

Keep in mind that `-p` doesn't accept every CLI option. Claude Code rejects `--bg`, for instance, with an error that names the conflict.